**Help-desk notes: explaining why a label couldn't be evaluated**

Our organization runs Inference hooks (Claude Enterprise) with file checks, a beta feature. Anthropic sends each covered upload to our AI security server in a file frame, and our policy denies files whose Microsoft Purview sensitivity labels couldn't be evaluated. The server's `deny_reason` might not reach the user on a file frame, so people ask us. Look up `sensitivity_labels.type` and `reason` for the frame, then answer as follows.

First sort by `type`. With `unreadable`, the file can hold a label and the obstacle lies in the file. With `not_checked`, Anthropic didn't read the labels or the read didn't finish.

*Under `unreadable`:*

- `encrypted`: "Your file is encrypted or rights-protected." Don't reverse this statement. Some protected files don't give this reason, so a different value doesn't prove a file is unprotected.
- `legacy_binary`: "The file uses an older binary Office format and no label could be read from it." The format alone isn't the trigger, since an old file whose label is readable comes back as `found`.
- `damaged`: "The file is damaged."
- `too_large`: "The label data, or the structure around it, takes more than the read allows." Don't tell the user that the upload broke the file size limit, which is unrelated.

*Under `not_checked`:*

- `time_limit`: "The label read ran out of time." Anthropic waits 1 second for labels.
- `failed`: "The read failed, was skipped by Anthropic, or gave an answer Anthropic couldn't rely on."
- `not_supported`: "The route you uploaded through doesn't read labels."

Either type can carry `null`, meaning no named reason fits.